**I figured that if the backend behind a tool rejects a request, the safest move is to abort the Claude run. Wrong?**

Aborting discards options. In a hand-written agent on the Claude API, a tool failure such as a malformed date, or an event refused for having too many attendees, shouldn't crash the program. Catch it and send the error message back in a `tool_result` block, the same block that normally carries tool output, with `is_error: true` added. Claude, `claude-opus-5-6` in Anthropic's calendar example, reads the error and has three ways to continue. It can call the tool again with corrected input, ask the user to clarify, or explain the limitation. A crashed process allows none of these, since the error text never reaches the model.